When a `ci-failure-rate` alert fires for continuous integration (CI) pipelines, one triage order runs as follows. Start by comparing the failure rate per pipeline with the previous day, using a query such as `sum(ci.test.failures) by (pipeline)`. Next, line up recent releases and merges to CI paths on a timeline. Pull one complete failure log from the log store and read it, since the sequence calls for more than the summary. After that, name the root cause, apply a fix, and resolve only when metrics return to baseline. This is the sequence acted out in INC-2008, a made-up thread labeled "FICTIONAL — test fixture" in the anthropics/oncall-kit GitHub repository.